**Per request, per object, or the whole bucket at once?**

*Claude Platform, EFS, S3. What's the unit of deletion for sealed data?*

The object. In an Amazon S3 bucket used for Enterprise Frontier Safeguards (EFS, in beta) on Claude Platform, Anthropic deletes an object once everything in it is past the retention period. That period is up to 28 days after you send the request, and it covers Sealed Safety Data: prompts, responses, and model reasoning, encrypted in Anthropic's format.

So an object stays as long as any of its contents is still inside the retention period, even if other contents have passed it. Anthropic performs the deletion, with no cleanup for you to set up. Old versions and some objects stay longer.